**What a memory store is**

A memory store in Claude Managed Agents (public beta) is a named container for text files, scoped to your workspace. Agents read and write those files during sessions, and the files persist between sessions. In a production deployment you typically create one store per end user. The link between your own user IDs and the store IDs is yours to keep: record that mapping in your own database, then look up the right store when a given user starts a new session.